`waitForJoinCallback` runs after `Join()` returns `SDKERR_SUCCESS` in the Zoom plugin's Linux Meeting SDK bot example, because that return value alone does not mean the bot is in the meeting. It waits for the SDK's `onMeetingStatusChanged` callback. The example notes that the implementation depends on one's callback handling and shows the typical form: a mutex and a `std::condition_variable` with a timeout of `join_timeout_ms`.

```cpp
std::unique_lock<std::mutex> lock(callbackMutex);
bool success = callbackCV.wait_for(
    lock,
    std::chrono::milliseconds(config.join_timeout_ms),
    [this]{ return joinSuccessful || ownerNotPresentError; }
);
return success && joinSuccessful;
```